**I tried to flag an abusive customer by sending `enforcement_status: "banned"` in a user profile update and got a `400`. What am I doing wrong?**

That field isn't yours to set. On Claude Platform, Anthropic sets `enforcement_status` and `enforcement_actions`, which report its own restrictions and bans on a user profile. Including either field in a create or update request makes the API return a `400`.

Your decision about the account belongs in a separate field, `external_user_details.account_status`. With the Python SDK, where `profile_id` is the profile's `uprof_` ID:

```python
client = anthropic.Anthropic()

profile = client.user_profiles.update(
    profile_id,
    external_user_details={"account_status": "suspended"},
)
```

If you build update requests from a retrieved profile, strip both enforcement fields before sending.